A sandbox resource for a Claude Managed Agents session on Amazon Bedrock comes in four kinds: a memory store, an S3 mount, an S3 object or a sandbox path. The beta API gives each kind its own parameter type, namely `BetaManagedAgentsMemoryStoreResourceParam`, `BetaManagedAgentsS3MountResourceParams`, `BetaManagedAgentsS3ObjectResourceParams` and `BetaManagedAgentsSandboxPathResourceParams`. Those four types are the alternatives of a single union named `BetaManagedAgentsBedrockSessionResourceParams`.